**I always thought the eSafety Commissioner only stepped in after something had gone wrong online. Is that right?**

That covers only part of its work. Australia's eSafety Commissioner, the government's independent online safety regulator, also raises public awareness, and it does so on four subjects: online safety issues, how to prevent risks, how to deal with harms, and the best pathways to support. Prevention is therefore in scope, along with guidance on handling a harm and finding help. Anthropic lists this function for Claude users in the Claude Help Center article about compliance with Australia's Digital Industry Standard (DIS Standard), next to the Commissioner's role in investigating complaints.